# Questions and answers: the life of a session in a TypeScript MCP client

These answers describe the `MCPClient` class from the TypeScript track of the Model Context Protocol (MCP) "Build an MCP client" tutorial, which requires the TypeScript MCP SDK 2.0.0 or higher.

**Does the server have to be running first?**
No. The SDK `Client`'s `connect` method starts it as a subprocess, using the command given to `StdioClientTransport`. It then talks to the process over stdio (standard input and output) and settles on a protocol version with it.

**How is the start command supplied?**
As one array, passed to `connectToServer(serverCommand: string[])`. For `["node", "server.js"]`, the command is `node` and the arguments are `["server.js"]`:

```typescript
this.transport = new StdioClientTransport({
  command: serverCommand[0],
  args: serverCommand.slice(1),
});
await this.mcp.connect(this.transport);
```

**Does each question open a new connection?**
It does not. The same connection stays open until the class's `cleanup` method closes it.

**What happens when a user types a question?**
`processQuery(query: string)` appends it to `this.messages`, the stored conversation, and enters `for (let turn = 0; turn <= MAX_TOOL_TURNS; turn++)`, where `MAX_TOOL_TURNS` is 10. Every pass makes one Anthropic Messages API call:

```typescript
const response = await this.anthropic.messages.create({
  model: ANTHROPIC_MODEL,
  max_tokens: MAX_TOKENS,
  system: SYSTEM_PROMPT,
  messages: this.messages,
  tools: this.tools,
});
```

`ANTHROPIC_MODEL` is `"claude-haiku-5-5"` and `MAX_TOKENS` is 10000. Text blocks from each reply accumulate in an array called `finalText`.

**Is every question kept in the conversation?**
All except refused ones. When `stop_reason` is `"refusal"`, the method runs `this.messages.length = historyLength`, restoring the length noted before the query was added, so that a follow-up does not carry the refused query back to Claude.